**Q: Got a 400 with `cmek_feature_unsupported` while reading our Claude Code default settings. Can I just overwrite them with a fresh copy?**

No, overwriting isn't possible while this error applies. When `GET /v1/organizations/claude_code/managed_settings/rbac_group_default` returns HTTP 400 with `cmek_feature_unsupported` in `error.details.error_code`, the stored settings document currently can't be read, and it can't be replaced either.

You have two ways forward. Contact support if you want to keep the settings. If you don't need them anymore, delete the group's settings or clear the default. The endpoint is part of the Claude Code Managed Settings API, which is in beta and available to Claude Enterprise organizations only.